`cache_control={"type": "ephemeral"}`, passed as a top-level argument to `client.messages.create` in the Anthropic Python SDK, enables automatic prompt caching. The system then caches the prompt through its last cacheable block. This example calls Claude Opus 5.6 and prints the token usage as JSON with `response.usage.model_dump_json()`.

```python
client = anthropic.Anthropic()

response = client.messages.create(
    model="claude-opus-5-6",
    max_tokens=1024,
    cache_control={"type": "ephemeral"},
    system="You are an AI assistant tasked with analyzing literary works. Your goal is to provide insightful commentary on themes, characters, and writing style.",
    messages=[
        {
            "role": "user",
            "content": "Analyze the major themes in 'Pride and Prejudice'.",
        }
    ],
)
print(response.usage.model_dump_json())
```